A designer at an architecture firm spent weeks setting up the look of the firm's pitch deck and the heading styles in its project reports. Colleagues now want AI help with those files, and he dreads spending afternoons repairing mismatched fonts and broken layouts afterward.

According to Anthropic, Claude for Google Workspace keeps existing formatting. The beta add-on brings Claude into Google Docs, Sheets and Slides, and Anthropic describes three behaviors. Claude builds from the deck's theme, which bears on the pitch deck. It follows the user's heading styles, which bears on the reports. It leaves surrounding formatting intact, so material around an edit keeps its appearance. The designer's colleagues can check the result themselves, because the add-on shows suggested edits in Docs and new slides in Slides before they are accepted.